Knowing what an Agent Skill does and who maintains it leaves two gaps for an architect: which MCP servers, packages or external services it requires, and when it was last evaluated and with what results. An enterprise's internal Skill registry should close both. In addition to purpose, owner and version, each entry records the first under dependencies and the second under evaluation status.